"Read the list" is the first step of List Mode in the Common Room plugin's prospect skill, the mode used when a seller supplies a list in place of search criteria. Claude is instructed to find one identifier for each row, and that identifier may be an email, a LinkedIn URL or a domain. Rows lacking any identifier are reported. The instruction also carries a prohibition: "never guess an email or domain from a name."